**`CLAUDE_RUNNER_CLIENT_PLATFORM` and `GIT_CONFIG_*` in `checkout`**

`CLAUDE_RUNNER_CLIENT_PLATFORM` tells the `checkout` lifecycle hook of a Claude Code self-hosted runner which client surface created the session, such as `web_claude_ai`, `desktop_app`, or `ios`. It requires v2.1.229 or later and is unset when no surface was recorded or recognized, so scripts under `set -u` expand it with a default:

```bash
"${CLAUDE_RUNNER_CLIENT_PLATFORM:-}"
```

`GIT_CONFIG_COUNT`, `GIT_CONFIG_KEY_n`, and `GIT_CONFIG_VALUE_n`, set from v2.1.280, carry git settings that the runner fixes for the git the hook runs. Self-hosted environments are in public beta on Team and Enterprise plans.